Three years of harvest records sit in files on the laptop of an analyst at a farming cooperative. He needs to get them into DataRobot, keep the datasets organized as new seasons arrive, and check that the data is sound before any project relies on it.

All three needs fall under `datarobot-data-preparation`, a skill in the DataRobot Agent Skills plugin from the Claude marketplace. It provides tools and guidance in four areas: data upload, dataset management, data validation, and preparing data for DataRobot projects. Moving the harvest files in is data upload, keeping the seasons in order is dataset management, and checking the records is data validation.

The skill's description states when it applies: "Use when uploading datasets, managing data, or validating data for DataRobot." A request to upload the harvest dataset and validate it for a DataRobot project names two of those three cases.